**Three steps remain once Docker Compose setup finishes**

The log line `init completed successfully` on the first host leaves three steps in a domain or ID correction for a Claude Enterprise MCP tunnel whose server certificate comes from setup. The first host gets the change applied. Every host added from it gets a corrected `.env`, plus a stored connect token when the tunnel ID is new. Those added hosts then take on the change through the final step, which is copying the new certificate to them.